**Why a Skill's full instructions are absent until they matter**

When a session begins, Claude has not yet read the instructions of any Agent Skill. Its system prompt holds just two metadata fields per Skill, `name` and `description`, taken from the YAML frontmatter. Once a request makes a Skill relevant, Claude reads `SKILL.md` from disk with bash Read tools and fetches further files the same way as the work demands them. Loading selectively from a filesystem like this is called progressive disclosure.